**Q: We're porting our integration from the Claude API to Microsoft Foundry. Do I need to look up a different name for the thinking-binding beta?**

Where a platform offers the betas related to preserved thinking, such as `thinking-binding-controls-2026-08-01`, the names are identical. How you pass them is what differs: the Claude API, Claude Platform on AWS, Amazon Bedrock, Google Cloud Vertex AI and Microsoft Foundry take them differently. Confirm in Foundry's own documentation whether the beta is available and how to send it, instead of copying your Claude API setup. Pin down the model as well, since the check (that a replayed `thinking` block matches the system prompt, tools and messages before it) applies only to models with preserved thinking.